**In headless Claude Code runs, do I always need a variable to make it wait for MCP servers, or does it wait by itself?**

Both mechanisms exist. Setting `MCP_CONNECTION_NONBLOCKING=0` makes a non-interactive session wait for MCP servers at startup:

```bash
export MCP_CONNECTION_NONBLOCKING=0
```

There is also a wait that doesn't depend on the variable. In non-interactive mode (`-p`), provided you haven't passed `--input-format stream-json`, Claude Code waits for servers that are still pending before the first turn, whatever `MCP_CONNECTION_NONBLOCKING` says. Passing `--mcp-config` explicitly gives that wait a longer deadline, with an exception for cached servers.